Remove first, switch second: that sequence keeps a self-hosted Claude Managed Agents server bootable when it changes from another provider to `gateway`. Certain settings aren't accepted by the `gateway` provider, and leaving one behind stops the server from starting. Review the configuration for all of them ahead of the change, because there is more than one. A specific setting to look for and delete is `inference.model_fallback`.